A curriculum coordinator hears that a math planning tool consults published lessons. He asks what it draws from them and whether their text gets copied into teachers' plans.

In the `k12-lesson-plan-creation` skill (anthropics/k12-teacher-skills), Claude makes two Learning Commons Knowledge Graph calls, starting from the standard's identifier:

```
find_curriculum_lessons(caseIdentifierUUID=<uuid from step 1>, author="Illustrative Mathematics")
find_materials_for_lesson(lessonIdentifier, materialSource=["lesson", "activity"])
```

From the first result Claude selects the single most relevant lesson, with grade-level match first. The second call returns the lesson overview and activity materials together. Claude extracts the activity names and sequence, the problem types and unknown positions addressed, and any explicit discourse moves. Full activity narratives and student-facing text are discarded, and the skill says they must not be reproduced verbatim.